**Q: Does lowering effort in the Claude API turn thinking off? And does effort do anything if there's no thinking?**

Lowering it makes thinking less likely without acting as an off switch. Effort, set with `output_config.effort` in the Messages API, controls how many tokens Claude spends on a response. On models that support it, a higher level makes Claude quicker to think and makes that thinking longer. At the lower levels, Claude may leave out thinking altogether when a problem is simple.

As for your second question, yes, it still matters. Effort applies to every output token, including ordinary text, tool calls and function arguments, so the parameter works whether or not thinking is active.